Early prototypes at a beekeeping-supply shop all ran in the area that came with its Claude Platform organization. The developer now wants to relabel that area "Hive Advice Bot", and her cost script has a special branch that treats rows with no workspace ID as belonging to it.

That area is the default workspace, which every organization has. It cannot be renamed, archived or deleted. To get a purposeful name, she creates an additional workspace and calls it what she likes.

The special branch is unnecessary with the Usage and Cost Analytics API, which reports the default workspace's usage and costs under its own `wrkspc_` ID. Only the legacy Usage and Cost API reports show `null` for its `workspace_id`. To learn the ID, she can read the `anthropic-workspace-id` header on a Claude API response to a request that resolved to the default workspace.